**`/goal` and authentication failures**

An active `/goal` in Claude Code reacts to an authentication failure differently depending on who manages the credentials. When Claude Code manages its own, the failure clears the goal (your completion condition), and you set it again after fixing the problem. When a host manages them for you, as the desktop app or a cloud session does, Claude Code keeps the goal active, because the host restores access on its own.